Kwame tests two OAuth registrations against one MCP server and has been hand-editing a JSON file between runs to swap client IDs. The MCP Inspector's CLI and TUI clients make that unnecessary.

The install-level client config defaults to `~/.mcp-inspector/storage/client.json`. The `--client-config <path>` flag points to a different file. Its fallback is the `MCP_CLIENT_CONFIG_PATH` environment variable, which `mcpdo`, the separate experimental connection client, also reads.

Three flags override `client.json` and have no environment variable: `--client-id <id>` for a static client's ID, `--client-secret <secret>` for confidential clients, and `--client-metadata-url <url>` for a CIMD metadata URL.

```bash
mcp-inspector --cli --server-url https://api.example.com/mcp --transport http \
  --client-id staging-client --method tools/list
```

Only the CLI and TUI define these flags. The web client takes the same settings in its Client Settings dialog.